**Q: I'm new to the Anthropic Terraform provider. Is there a resource for capping how much gets spent, and what do I have to fill in?**

Yes, it is `anthropic_beta_spend_limit`. Each instance of this resource is a configured spend limit, meaning a cap on metered spend that applies to one scope over one period. Two arguments are required: `amount`, the size of the cap, and `scope`, what the cap applies to. Two more are optional: `period`, the window the limit resets over, and `betas`, extra values for the `anthropic-beta` header. The resource belongs to the provider published at `anthropics/anthropic`, which is public beta pre-release software, so Anthropic warns that breaking changes may require updates to your configuration.